Anthropic Human Review affects which workspaces can host App Attest, the method by which iOS and macOS apps call the Claude API directly from the device. If a workspace has Anthropic Human Review turned off, App Attest doesn't work there. Check this before creating an app integration, the app's registration in the Claude Console, because the workspace selected in the **Workspace** dropdown pays for the app's usage and can't be changed for that integration later.